**Research agent under `limited` networking: anything to configure?**

*I'm planning a Claude Managed Agents agent that looks things up online, and I intend to reuse an environment with `limited` networking and no hosts configured. The web tools are enabled on the agent. Good to go?*

One piece is missing. Although web search and web fetch execute outside the sandbox, an environment set to `limited` networking applies its `allowed_hosts` list to them as well. While that list names no hosts, web search comes back with no results and web fetch with no pages, even though both tools are switched on. Work out which hosts your agent needs and add them to the environment's `allowed_hosts` list. Claude Managed Agents is in beta.